Procurement at an airline-meal catering company asks whether the menu-planning tool's US-only markup would be the same "on Amazon or Google." The answer depends on which offering is meant, since each cloud has two.

Anthropic prices the `inference_geo` parameter, which sets where inference runs on Claude 4.6 and later models, at 1.1x the standard rate for `"us"` and at the standard rate for `"global"`. That pricing covers three platforms:

* the first-party Claude API
* Claude Platform on AWS
* Claude Models on Google Cloud (Anthropic managed)

It doesn't cover the partner-operated platforms, Amazon Bedrock and Claude Models on Google Cloud (Google managed). They have their own regional pricing, and `inference_geo` isn't applicable there, because the endpoint URL or inference profile determines the region. A quote for either of those two has to use that platform's regional prices.